A procurement specialist spends part of each day moving between a chat with Claude and a browser tab holding supplier documents on Files.com. He wants to know which of those file chores he could handle from the conversation itself.

The Claude marketplace listing for Files.com answers this in one sentence. It says the Files.com MCP connector, which links a user's Files.com site to Claude, makes "it easy to find, access, upload, organize, and share business-critical files directly from your AI workflow." That is the listing's own description, and it names five activities: finding, accessing, uploading, organizing and sharing. For the procurement specialist, locating a supplier's price sheet, putting a new quote on the site, tidying folders and passing a document along all fall under those verbs. Claude does this work within the permissions of his connected Files.com account.